About four and a half minutes after the last request started, with no new user message in sight, a 5-minute prompt cache entry on Claude Fable 5.2 is close to expiring. The application can save it by sending that last request again, asking for zero output tokens and leaving streaming off:

```json
"max_tokens": 0,
"stream": false
```

The charge is one inexpensive cache read, nothing is billed for output, and the timer starts over. This technique is the `max_tokens: 0` keep-alive, and it applies likewise to Claude Fable 5.1, Claude Mythos 5.2 and Claude Mythos 5.1.